**Q: Our device is novel. Am I right that the clinical-trial-protocol skill can look for De Novo precedents by a similar mechanism, not only by the same device type?**

A: Yes. The De Novo Research Track, Step 2A.3c of the clinical-trial-protocol skill in Anthropic's anthropics/healthcare repository, is meant for novel devices, and it tells Claude to query the FDA De Novo Database by device type or similar mechanism. From relevant De Novo grants, Claude extracts the DEN number and device name, the classification decision (Class I or II) and, for Class II, the special controls imposed. It also captures the clinical evidence required, namely study designs and sample sizes, and the rationale for why the low-moderate risk determination was made.